Once your application has run a `navigate` call from Claude's browser use tool, the `tool_result` tells Claude which tab it loaded. Next to a text block such as "Navigated to https://example.com/docs", the result's content includes structured tab details:

```json
{
  "type": "browser_state",
  "tabs": [
    {
      "tab_id": "tab-1",
      "title": "Documentation",
      "url": "https://example.com/docs",
      "active": true
    }
  ]
}
```

The content block that carries this tab report in the Claude Messages API has the type `browser_state`.